A finance dashboard's assistant should receive charts drawn by a remote analytics server and also keep a stable set of tools for the length of a chat. Both depend on which version of the MCP connector (beta) the request selects. The connector links the Messages API to remote Model Context Protocol servers, and the name in the `anthropic-beta` header picks its version:

| Beta header | Pinned tool lists | Images from tools |
| --- | --- | --- |
| `mcp-client-2026-11-21` | Yes | Yes, except images the API leaves out |
| `mcp-client-2026-09-15` | Yes | No |
| `mcp-client-2025-11-20` | No | No |

A pinned tool list is a fixed copy of a server's tools. The dashboard needs `mcp-client-2026-11-21`, the only one of the three offering both capabilities. A product needing pinning without images could use `mcp-client-2026-09-15`, while `mcp-client-2025-11-20` provides neither. The chosen header must be one the platform accepts.